**Q: As far as I know, `askSideQuestion()` only knows about the last finished turn, so asking mid-turn is useless. Still true?**

That was the behavior before version 0.3.280 of the Claude Agent SDK for TypeScript. The 0.3.280 release improved `askSideQuestion()` so that a question asked while a turn is running sees that turn instead of only the last completed one. What it sees is the running turn's prompt, its replies so far and the tool results that have finished so far. A tool call still in progress has no finished result yet, so its output is not part of that view.